**Can Claude pull a truck's fault codes from Samsara, or is it limited to basic vehicle info?**

Fault codes are included. Through the Samsara MCP plugin, which connects Claude to your Samsara account, Claude can look up four kinds of records: vehicles, trailers, drivers and equipment. The details available in these lookups include trips, utilization, engine data and fault codes. You could ask Claude about the fault codes on one of your trucks, for instance, or about how much a piece of equipment is being used, and it would answer from live Samsara data.